**Old tasks are piling up in Claude Desktop, with uploads and outputs attached. Any admin setting to expire them?**

Yes: `taskSessionRetentionDays`, shown in the app as "Task retention period". This managed-configuration key takes an integer from 1 to 3,650 and has existed since version 1.52386.0. Claude Desktop deletes tasks, with their uploads and outputs, after that many days without activity. Projects and memory stay, and so do a task's artifacts.

The setting applies only in third-party mode. Leaving it unset means no deletion, and a value the app cannot read deletes nothing. Pinned sessions are not protected, and deletion can start soon after the app gets the period. Before Claude Desktop 19.28495.0 the key's name is `coworkSessionRetentionDays`.